Reading through a compose file, a new hire at a comic-book distributor sees that the installer service is configured with `init` arguments. He asks whether refreshing the certificate through that same service will repeat the whole first-time installation for the warehouse server that Claude calls.

It won't. The deployment is an MCP tunnel (research preview on Claude Platform) on Docker Compose with programmatic access, and renewal of the server certificate is run from `mcp-tunnel/`:

```bash
docker compose run --rm setup renew-cert --output=dir:/data
```

The arguments typed after `setup` replace the service's `command`, which is where the `init` arguments live. The service's `entrypoint` is kept. The container therefore executes:

```bash
/setup renew-cert --output=dir:/data
```

The `init` arguments are not run, and `docker-compose.yaml` needs no edit for a renewal. The proxy picks up the new certificate without a restart.